# How to try the assistant-ui spreadsheet analyst

The assistant-ui quickstart (`managed-agents/assistant-ui` in Anthropic's claude-quickstarts repository) puts a spreadsheet analyst in a browser chat. assistant-ui draws the interface, and each conversation is backed by a single Claude Managed Agents session, which stores the transcript, runs `bash` and pandas in a sandbox, and reports every step as an event. Anthropic auth is the only credential the app needs.

1. **Start the app.**

   ```
   npm run dev
   ```

2. **Open it.** Go to `localhost:3000` in a browser.

3. **Add data.** Drag the included file `sample_data/sales.csv` into the chat.

4. **Ask a question.** The first message is what creates the session. assistant-ui invokes the thread-list adapter's `initialize()` at that moment, and `initialize()` calls `sessions.create()`. The same message then retitles the session on the server, so the name in the sidebar matches the name in the Anthropic Console.

5. **Wait for the pause.** The agent definition in `agents/spreadsheet-analyst.md` sets `bash` to `permission_policy: always_ask`. When the analyst wants the shell, the session does not execute the command. It emits an `agent.tool_use` event and then parks, meaning that it goes idle until it gets an answer:

   ```
   session.status_idle { stop_reason: { type: "requires_action", event_ids: ["sevt_..."] } }
   ```

6. **Approve inline.** Each shell command waits in the chat for approval before it runs, so read the command and decide there.